**Billing address on Claude Pro, Max and self-serve Team plans**

On Claude Pro, Max and self-serve Team plans, the billing address is set automatically to match the billing address of the payment method. That address then determines how taxes are calculated on Claude purchases. A subscriber who needs an address different from the payment method's must contact Anthropic's Support team with documentation verifying their primary business location.